**HTTP `413` on an Inference hooks file frame**

HTTP `413` from an AI security server gets no special treatment in Inference hooks (Claude Enterprise only). Like any other rejection of a file frame, the upload request sent by beta file checks, it is a webhook failure rather than a deny verdict. The organization's failure handling setting then applies, and under **Allow the request** the file proceeds uninspected. Unless the hook is in shadow mode, each such failure also counts toward the circuit breaker. If the breaker trips, prompt checks stop as well as file checks.